Ski season is over, and the developer of a resort's snow-report chatbot wants to switch its project off until December and switch it back on then. Archiving the bot's workspace on Claude Platform looks like an off switch, but there is no way back from it.

Archiving a workspace can't be undone. Within seconds, every Developer API key created for that workspace is archived, so a chatbot still holding one of those keys in December has an archived key. Keys scoped to the whole organization lose the ability to act in that workspace too. Since the resort plans to reuse the project, the developer leaves the workspace unarchived.

One workspace needs extra care. The Claude Code workspace is created automatically when a member first signs in to Claude Code with a Console account, and archiving it stops the organization's members from signing in to Claude Code through Console billing.